**Q: People attach files to our Request Tracker tickets all the time. I think I saw that the RT plugin for Claude has dedicated tools for those. True?**

That's true. The RT (Request Tracker) MCP (Model Context Protocol) server, listed as a plugin in the Claude marketplace, has three tools for attachments:

- `get_ticket_attachments`
- `get_attachment`
- `save_attachment`

Note the spelling when referring to them: `get_ticket_attachments` is plural, while `get_attachment` and `save_attachment` are singular. These three sit in the plugin's tool list alongside its tools for tickets, queues and users. The server connects Claude to a live RT (Request Tracker) instance via the REST2 API.